A chief of staff notices that the salespeople, the delivery team and the developers all want AI help, but their days look nothing alike and a single generic assistant fits them poorly. Translucent organizes its internal agents by role. Jack O'Hara, the company's founder and CEO, described the setup in "The Claude Code guide for startups" (August 20, 2026).

"Our engineers use Claude Code to spin up an in-house marketplace of specialized internal agents, organized by role, so engineering, delivery, and sales each get tools built for how they actually work," he said. At Translucent the engineers are the builders, Claude Code is what they build with, and the result is an internal marketplace. Applying that approach, the chief of staff would ask engineering to create specialized agents for each function and group them by the role they serve.